Renée, the only privacy counsel at her company, wants to try a new assistant for her contract and request work. IT hasn't approved any links to the shared drive or team chat, and she wonders whether setup has to wait.

It doesn't. The privacy-legal plugin, in Anthropic's claude-for-legal GitHub repository, starts with a setup skill called cold-start-interview. During setup it checks three kinds of integration: document storage (Google Drive, SharePoint), Slack, and scheduled-tasks. The skill tells the user, "You don't need all of these. Core features work with file access alone." Features that need a missing connector fall back to manual steps instead of failing silently.

Renée can start the interview now:

```
/privacy-legal:cold-start-interview
```